**What stop sequences are useful for**

Stop sequences are strings that make Claude end its response as soon as it generates one, which controls a response's length or endpoint. The Claude Academy course on Claude with Google Cloud's Vertex AI names four uses where they are particularly helpful: limiting list lengths, stopping at specific markers or delimiters, creating consistent output formats, and preventing overly long responses. They are sent as a list in the `stop_sequences` parameter.